**Lifecycle rules and a retired EFS bucket**

Your bucket's lifecycle rules determine when Transcripts and Safety Cases leave a customer-owned Amazon S3 bucket that you've stopped using for Enterprise Frontier Safeguards (EFS), a beta feature of Claude Platform. Those already stored remain until the rules expire them. Sealed Safety Data follows a different path: after you remove Anthropic's access, it stays in the bucket until you delete it yourself.